`CMA_EGRESS__ALLOWED_HOSTNAMES` is the environment variable for `egress.allowed_hostnames`, the list of public hosts that sandboxes of a self-hosted Claude Managed Agents server can reach through the egress gateway. The setting has no default, and every entry is an exact hostname. A bare entry such as `api.example.com` permits port 443 for `https` URLs and port 80 for `http` URLs. Adding a port, as in `api.example.com:8443`, permits that single port. Set the list only together with `egress.gateway_enabled: true`, or the server doesn't start.